**Practice problems: Claude API latency levers**

**Problem 1.** A coding agent built on Claude occasionally repeats tool calls without finishing. A support chat keeps customers waiting. A report generator writes overly long replies. Which unit should each limit count?

*Solution.* Calls for the agent, since looping is the risk. Seconds for the chat, since a user is waiting: a task timeout together with the elapsed time shown to the model. Tokens for the report generator.

**Problem 2.** A developer sets `max_tokens` and expects the model to ration tokens over a ten-call loop. What is wrong?

*Solution.* `max_tokens` is a stop: the API enforces it on a single response, and the model has no view of it. The token count that the model can see across a loop is a task budget. A task budget is a signal, so nothing enforces it.

**Problem 3.** An application's replies begin after very little thinking. Its model accepts a setting that turns off up-front thinking at the effort level in use. Should the team expect an earlier first visible output?

*Solution.* No. The setting pays off only where a long think would have opened the reply. Here it offers no gain and still puts quality at risk.

**Problem 4.** p99 latency, the duration of the slowest tasks, is far above target. One engineer wants retries, another wants hedges, and a third wants a timeout. Who is right?

*Solution.* The information given cannot settle it. The fitting lever follows from the reason those tasks are slow, and nobody has diagnosed that yet.